A hospital-supply distributor's dashboard turns a row red and unsubscribes from it the instant an agent's bulk invoice-matching job reports trouble. Those rows never get a final outcome recorded.

The job is a dynamic workflow run in Claude Managed Agents (beta), the mechanism an agent uses for work with many pieces. A failing run is announced in two steps. `workflow_run.error` comes first. `workflow_run.status_ended` follows it, with `result.type` set to `"error"` and the same error repeated inside `result.error`.

The dashboard stopped listening one event early. It can show the failure when `workflow_run.error` arrives, but the row should stay tracked under its `workflow_run_id` until `workflow_run.status_ended` closes it. Both events come on the stream of the session's primary thread, and listing the session's events returns them as well. No webhook delivers them.